A shop's contact form already captures the customer's question before anything else happens. Ingrid, who maintains the site, wants that question handed to the support agent in the very request that opens the conversation, and she had been planning to squeeze it into the title field.

Claude Managed Agents has a proper place for it. The body of the beta Create Session endpoint (POST `/v1/sessions`) accepts `initial_events`, an array that can carry a first user message. The event has the type `user.message`, and its `content` array holds a text block:

```json
"initial_events": [
  {
    "type": "user.message",
    "content": [
      {"type": "text", "text": "Where is my order #1234?"}
    ]
  }
]
```

Ingrid places this beside `agent` and `environment_id`, fills `text` from the form, and keeps `title` for a short label such as "Order #1234 inquiry". The same shape appears in the examples for `api.anthropic.com`, Claude Platform on AWS and Google Cloud (Anthropic managed).